A help desk technician named Omar gets a ticket: an accountant's Claude Desktop isn't behaving like her colleagues' copies. Her laptop was once set up through device management, and Omar has been guessing whether the app follows those old settings or the ones the company now manages in a browser.

Claude Desktop can answer that itself. In the app, Omar goes to **Help > Troubleshooting > Generate Diagnostic Report**, which shows where the app read its configuration from. This is the first troubleshooting step for Claude Desktop 3P deployments using the Enterprise Admin Console, where Anthropic hosts the configuration in place of an MDM profile or a bootstrap server.

A correct setup has two visible signs: the account menu at the bottom of the sidebar shows the organization's name, and **Settings > Privacy** names the inference provider.